**Q: I set `OTEL_EXPORTER_OTLP_METRICS_ENDPOINT` in Claude Code's managed settings to send metrics to a separate backend, but sessions in Claude Desktop on 3P aren't using it. Why?**

Once `otlpEndpoint` is set in Claude Desktop on third-party (3P), every signal goes to that single address. Sessions in the Claude and Code tabs then ignore Claude Code's per-signal endpoint variables in Claude Code's own settings on the device, and managed settings are no exception. The ignored variables are:

- `OTEL_EXPORTER_OTLP_LOGS_ENDPOINT`
- `OTEL_EXPORTER_OTLP_METRICS_ENDPOINT`
- `OTEL_EXPORTER_OTLP_TRACES_ENDPOINT`

To split signals across destinations, do the routing in your OpenTelemetry collector. It receives everything at the `otlpEndpoint` address, and you configure it to send metrics to one backend and logs or traces to another.